**Closing the unreviewed subagent gap**

A subagent in Claude Code could once request a blocked action without that request being reviewed. The gap was closed in version 2.1.178 by adding a check ahead of launch: each subagent spawn is now evaluated before the subagent starts. The component that performs this evaluation is the classifier used by Claude Code's auto mode.